**Stripping of cached thinking blocks on older models**

Stripping of thinking blocks is how older Claude models handle a regular (non-tool-result) user message when thinking is enabled. It affects Haiku models through Claude Haiku 4.5, Opus models earlier than Opus 4.5, and Sonnet models earlier than Sonnet 4.6. The Claude API removes previously cached thinking blocks from context, and each message after the first removed block falls out of the prompt cache. In agent loops the symptom is a jump in `cache_creation_input_tokens` on turns where a plain user message comes after tool use.